An open-source maintainer wrote a folder of instructions for summarizing pull requests and wants her Claude Managed Agents agent to use it. Her workaround is to create it by hand, look up the identifier and paste that into the agent's definition.

With `ant apply`, the Anthropic CLI's file-sync command (`ant` 2.18.0 or later), the lookup is unnecessary. The folder is a skill, meaning a directory with `SKILL.md` at its root. The agent file gives the path to that directory, relative to the agent file:

```markdown
---
# agents/reviewer.md
name: Reviewer
model: claude-sonnet-5-6
skills: [../skills/pr-summary]
---

You summarize pull requests for maintainers.
```

`ant apply` applies the skill too and fills in its ID. An ID such as `agent_01...` or `env_01...` belongs in a file only when it refers to a resource that the repository's files don't manage. Any other value is sent as written.